**Worked example: getting a list out of MCP sampling**

A Model Context Protocol (MCP) server wants a list of 5 to 100 items from the client's model, requested through `sampling/createMessage`. Output that conforms to a schema is a major use case of sampling.

SEP-1577 (Sampling With Tools, a Standards Track proposal created 2025-09-30, now Final) describes the most common workaround: supply a single tool and set `tool_choice: "required"`. The output is then guaranteed to be a tool call whose inputs conform to the tool's input schema. The SEP enables this for sampling through `toolChoice`, on clients that declare the `sampling.tools` capability:

```typescript
params: {
  messages,
  tools: [submitListTool],          // the single tool
  toolChoice: { mode: "required" }
}
```

The server reads its data from the `input` field of the returned `tool_use` content. A bare array cannot go there, because tool inputs must be an object with properties. The author has to wrap the list in a named property, and choosing that name interacts with the prompting strategy.

The SEP sketched a more direct route, a `format` param:

```typescript
format: {
  type: "json_schema",
  "schema": {
    "type": "array",
    "minItems": 5,
    "maxItems": 100
  }
}
```

With it, a top-level array, or another schema type that tool inputs do not allow, could be requested as is. The `format` param was only an illustration. Simpler structured outputs were one of the follow-ups that SEP-1577 left out of scope without precluding them, along with streaming, cache friendliness, client-run agentic loops over server tools, and clients exposing tools to servers. The SEP is a historical record, and the current specification holds the authoritative requirements.